A support bot for a furniture retailer runs on Claude Opus 4.6 and searches the help-center articles even when a customer only says thanks. Its prompt has two lines left from an earlier model that rarely searched: "Default to using the article search" and "If in doubt, use the article search."

This is overtriggering, meaning a tool fires more often than it should. Tools that earlier models underused are likely to trigger appropriately on Claude Opus 4.6, so the old nudges overshoot. The fixes go as follows:

1. Swap the blanket default for a targeted instruction: "Use the article search when it would enhance your understanding of the problem."
2. Delete the "If in doubt" line, because instructions of that kind cause overtriggering.
3. If Claude Opus 4.6 is still too aggressive after the prompt changes, fall back on a lower `effort` setting.